A new teammate needs to see the Claude Console for your Claude Platform on AWS organization, so where do you add them? The change is made in AWS IAM, which holds organization membership for this platform in place of the Claude Console. Because console sign-in is federated through IAM, the teammate has to be able to assume a role with the right permission attached. That permission is `aws-external-anthropic:AssumeConsole`.